**Getting the status and request ID from a failed Claude API call in Go**

*Go SDK. Call failed. Want to log the HTTP status and the request's ID. Do I have to parse the error string?*

No parsing is needed. The Go SDK's `*anthropic.Error`, which it returns for non-2xx Claude API responses, has a `StatusCode` field and a `RequestID` field. Unwrap the returned `err` and read them directly:

```go
var apierr *anthropic.Error
if errors.As(err, &apierr) {
    fmt.Println(apierr.StatusCode, apierr.RequestID)
}
```

Both fields are there for any API error you handle, including statuses that you haven't written a dedicated branch for. That makes `apierr.StatusCode` and `apierr.RequestID` the values to record in the `default` case of a status `switch`.